**Q: Our consultant wants something written, not a chart. Do I have to write up Claude's gift pyramid myself?**

No. In the Claude app, ask Claude to write the feasibility memo version of the pyramid. The pyramid splits your campaign goal into tiers of gifts, and each tier can have a prospect gap: the difference between the qualified prospects it requires and what a typical pipeline holds. The memo turns each tier's gap into a paragraph that you can hand to a consultant or a board chair. Keep in mind that the prospect ratios underneath are sector rules of thumb, so if you know your own conversion rate, tell Claude before requesting the memo.